**Making a budget count running time or cover a custom model ID**

If you run Claude Managed Agents on your own server and need spending limits that include running time, or that work with a model ID of your own, configure custom prices on the server first. The reason lies in how session budgets are calculated there: they draw on the server's price table. Until you change it, that table holds the default values, which are Anthropic's list prices at the time of your installed release.